**Our Electron app is an installed desktop program, not a website. Can't we just bundle the Zoom SDK secret with it and sign tokens locally?**

The Zoom plugin's guidance says no. The security baseline in the Meeting SDK Electron setup guide, part of the partner-built Zoom plugin in Anthropic's knowledge-work-plugins repository, states: "Keep SDK secret off client." The guide is written for Electron specifically, so the rule covers desktop apps like yours. Token work goes on a server. A backend endpoint for signing the SDK JWT (JSON Web Token) is one of the guide's prerequisites, and step three of its minimal setup checklist is to implement a secure backend endpoint for JWT generation. The secret therefore stays out of the shipped app, and signing happens on the backend.